**Q: Each Claude Code worktree needs my environment variable file, but it's git-ignored and I don't want to commit it. Must I copy it over manually every time?**

No. Put a `.worktreeinclude` file at the root of the repo and list in it the git-ignored files you need. Claude Code copies those files into each worktree, the independent file tree a session gets when you start it with a command like `claude --worktree feature-auth`. This suits an environment variable file or a local config that every worktree needs but that should stay out of version control.